`APITimeoutError`, reached as `anthropic.APITimeoutError`, signals that a Claude API request sent through the Anthropic Python SDK exceeded its timeout. Timeouts are covered by retries: the SDK tries a timed-out request again according to `max_retries`, which is 2 unless changed. The timeout itself defaults to 10 minutes.

```python
import anthropic

client = anthropic.Anthropic(timeout=20.0)

try:
    client.messages.create(
        model="claude-opus-5-6",
        max_tokens=1024,
        messages=[{"role": "user", "content": "Hello"}],
    )
except anthropic.APITimeoutError:
    print("Request timed out")
```